**Returning tool results out of order**

Claude asks a calculator tool for 10 + 10 and then for 30 + 30 in a single Claude API response, yet your server returns 60 first and 20 second. Claude can still pair them correctly, provided that each result is labeled. The first request was `ab3` and the second was `po9`, so 60 goes back marked `po9` and 20 goes back marked `ab3`. These labels are the unique IDs given to each tool call, and every result must carry the matching one in its `tool_use_id` property.